An anomaly alert fires at a travel guidebook publisher: per-user web searches in Claude stepped up from mid-November 2026, with no campaign or new hires to explain it. The developer suspects duplicate rows in her import.

A counting fix is the likelier cause. Her import reads the top-level `web_search_count` from the List User Activity endpoint of the Claude Enterprise Analytics API. Before the fix announced on November 23, 2026, that field did not count every search tool that Claude uses in chats, so it left out some searches. The corrected count includes them and can be higher, with most of the added searches coming from Chat and Cowork unified.

The fix applied to data for November 17, 2026 (UTC), and later, and it did not recount earlier days. Her alert's baseline should start at November 17, using freshly pulled numbers for those days.